`example.com/blog` means different things to Claude's two web tools when it appears in `allowed_domains` or `blocked_domains`, the lists that filter reachable domains. Web search understands subpaths and matches whatever follows the path, so the entry matches `example.com/blog/post-1`. Web fetch compares the domain only, and an entry that contains a path never matches any URL it fetches.